**The `worker_token_key` row**

The `worker_token_key` entry in the `store_config` table is what you delete to replace the key that signs workers' tokens in self-hosted Claude Managed Agents. Do this if you rotated the encryption key because it might have leaked, since anyone with the earlier key and an old backup can still sign those tokens. During the upgrade, right after backing up the database, make sure that every server has stopped and run:

```sql
DELETE FROM store_config WHERE key = 'worker_token_key';
```

The new release creates another key when it starts.